**`exclude_tools` in tool result clearing**

`exclude_tools` is a configuration option of `clear_tool_uses_20250919`, the tool result clearing strategy in the Claude API's beta context editing feature. It takes a list of tool names. Results from a listed tool are never cleared, so it is the fix when Claude loses something it needs from that tool's results. The cost is that those results keep taking up context. The option is spelled `excludeTools` in the Java and PHP SDKs and `ExcludeTools` in the C# and Go SDKs.